**`syncRef` in a pinned git marketplace entry**

`syncRef` applies to a git plugin marketplace entry in Claude Desktop on 3P that is pinned, meaning its `ref` holds a full commit SHA. The field names a branch or tag. The in-app configuration window, in Claude Desktop 20.24353.0 or later, looks in that branch or tag for a newer commit. Setting `syncRef` has no effect on the version that devices receive.